The return value of `client.beta().webhooks().verify(&body, &headers)?` in the Claude Rust SDK is the parsed webhook event. For a Claude Managed Agents (beta) delivery, the method checks the signature and the timestamp, and on success it hands back the event that the delivery carried. Verification and parsing therefore happen in the same call.

```rust
let event = client.beta().webhooks().verify(&body, &headers)?;
// `event` is the parsed event from a verified delivery
```

The `body` passed in has to be the raw request body.